**"You no longer have access" on your own artifact**

The day after moving her personal Claude account into her agency's Team organization, Chloe, a copywriter, clicks a bookmarked link to a style checker she built with Claude. The page says she no longer has access, and a preview in a moved chat says the same.

The artifact has probably just changed address. When a personal account migrates to a Team or Enterprise organization, artifacts in the Artifacts tab move as private copies under new links, provided artifacts are available to her in the organization. Old links, and previews in moved chats, may therefore report lost access. Chloe should look for the new copy in her organization account instead of using the bookmark.

Some artifacts don't make the trip at all: Claude Data artifacts, other artifacts that store data, and a few other kinds don't move.